**An older rejection of 1M Sonnet behind a gateway**

Older Claude Code releases refused to switch to Sonnet's 1M-context variant when they were unable to confirm that the account had usage credits, even though requests went to an LLM gateway set through `ANTHROPIC_BASE_URL` and the saved claude.ai login remained the credential in use. That refusal applied to versions earlier than v2.1.229. The command that was turned down was this one:

```text
/model sonnet[1m]
```